**Creating a Managed Agents deployment on Claude Platform on AWS**

*We're on Claude Platform on AWS. I figured I'd swap the hostname and keep my Anthropic API key as the bearer token. Is that the way?*

Anthropic's AWS example authenticates differently: it signs the request with AWS SigV4 (AWS request signing) in place of an Anthropic API key. The Create Deployment call (Managed Agents beta) goes to a regional host:

```bash
curl https://aws-external-anthropic.$AWS_REGION.api.aws/v1/deployments \
    -H 'Content-Type: application/json' \
    -H 'anthropic-version: 2026-10-21' \
    -H 'anthropic-beta: managed-agents-2026-04-01' \
    --aws-sigv4 "aws:amz:$AWS_REGION:aws-external-anthropic" \
    --user "$AWS_ACCESS_KEY_ID:$AWS_SECRET_ACCESS_KEY" \
    -H "x-amz-security-token: $AWS_SESSION_TOKEN" \
    -H "anthropic-workspace-id: $ANTHROPIC_AWS_WORKSPACE_ID" \
    -d @deployment.json
```

`--user` supplies your access key pair, `x-amz-security-token` carries the session token, and `anthropic-workspace-id` identifies your workspace. `deployment.json` is a placeholder for your request body.